An application that requests an on-demand summary from the Claude API (beta header `compact-2026-09-04`) should expect no conversational answer and no thinking in the result. All messages in the request are summarized a single time, and the one thing returned is the `compaction` block containing that summary. Code can recognize this outcome by reading `stop_reason`, whose value is `"compaction"`.